**Uploads fired back to back all afternoon**

A city transit agency's job publishes a service-alert plugin. During a run of server errors it checks for a stored copy, finds none, resends at once, and loops with no exit.

When you resend failed uploads through the Plugins API on Claude Platform, wait with backoff between uploads, so that the pauses grow longer. Choose a limit of your own, such as a number of attempts. At that limit, stop and contact support with the `request_id`, which means the job should keep that value from failed responses.

A limit matters because no endpoint accepts an `Idempotency-Key`, a repeat can store the same files twice, and a single version cannot be deleted. Count SDK retries too: by default one call can send the upload up to three times. Setting `max_retries` to `0` on the uploading client (`maxRetries` in TypeScript and PHP) sends one request per call.